**`null` as a web tool domain list**

`null` is an accepted value for `allowed_domains` and `blocked_domains` on the `web_search` and `web_fetch` entries in Claude Managed Agents (beta header `managed-agents-2026-04-01`). It means that the list applies no restriction, and leaving the field out has the same effect. An empty array is treated differently and is refused with an error that includes `allowed_domains: Empty list of domains is ambiguous. Provide at least one domain or null.` This JSON config entry sets no per-tool restriction:

```json
{ "name": "web_search", "allowed_domains": null }
```